**End users type the prompts in our product, and they've never heard of Skills. Will Claude still work out that a request for slides calls for the PowerPoint one?**

Yes, provided your Messages API request makes the Skill available. Claude automatically matches the task to the relevant Agent Skill. Take a `claude-opus-5-6` request through the Python SDK that includes these arguments:

```python
container={
    "skills": [{"type": "anthropic", "skill_id": "pptx", "version": "latest"}]
},
messages=[
    {
        "role": "user",
        "content": "Create a presentation about renewable energy with 5 slides",
    }
],
tools=[{"type": "code_execution_20260521", "name": "code_execution"}],
```

The prompt never mentions a Skill. Because it asks for a presentation, `claude-opus-5-6` determines that the PowerPoint Skill is relevant. Your code supplies `container.skills` and the required code execution tool, and the user simply describes the task.